The Claude 4.6 family (Opus 4.6, Sonnet 4.6, Haiku 4.5) should not be sent screenshots of 1920x1080 or above, Anthropic advises in its May 13, 2026 computer and browser use guide. Such images exceed the family's pixel limit and are silently downscaled. Claude Opus 4.7 has a higher ceiling of 3.75 MP, so 1080p and 1440p are within budget there. Even on Opus 4.7, Anthropic says to avoid native 4K without downscaling.